**If agent replies carry no citations, can I skip the citation setting?**

*I've heard Managed Agents output isn't cited anyway, so I planned to strip that field from the search results my custom tool returns.*

Leave it in. You heard correctly that `agent.message` events in Claude Managed Agents contain no citations, but the `citations` field is still mandatory there on every `search_result` block, and `enabled` should be `true`:

```json
{
  "type": "search_result",
  "source": "https://docs.company.com/setup",
  "title": "Setup Guide",
  "content": [{ "type": "text", "text": "Run the installer first." }],
  "citations": { "enabled": true }
}
```

Setting it to `true` doesn't make citations show up in `agent.message` events, so don't build a source display that expects them there. Send the block in a tool result, such as `user.custom_tool_result`, the only kind of place Managed Agents accepts it.